**A helper that adds sample inputs to every tool**

To keep requests uniform, Dae-ho wrote a function that attaches sample inputs to each tool his tutoring app declares. He used it on the shell tool first and is now about to run the code-running tool through it.

That helper needs an exception. In the beta Claude Messages API (`POST /v1/messages`), every code execution tool definition (`code_execution_20250522`, `code_execution_20250825`, `code_execution_20260120` and `code_execution_20260521`) accepts four optional fields: `allowed_callers`, `cache_control`, the boolean `defer_loading` and the boolean `strict`. None of them lists `input_examples`. The bash tool definitions, `bash_20241022` and `bash_20250124`, do list that field, which is why the helper suited them.

Dae-ho skips the sample inputs for code execution and builds a JSON `tools` entry from listed fields only:

```json
{
  "type": "code_execution_20250825",
  "name": "code_execution",
  "strict": true
}
```